**Claude apps gateway: what do I have to run to host it?**

Two pieces are involved: a container and a database. The Claude apps gateway runs as a single stateless container on Linux, and a PostgreSQL database backs it. Because the gateway is self-hosted, the organization operates it on its own rather than using it as a hosted service. Once running, it acts as the control plane for Claude Code on Amazon Bedrock, Google Cloud, or Microsoft Foundry, handling corporate single sign-on (SSO) login, centrally enforced policy, role-based access, and per-user cost attribution.